**How many tools come with the Asana plugin for Claude Code, and how do I call them?**

More than 30, according to the plugin's listing in the Claude plugin marketplace, which gives the figure as "30+". The tools cover project and task management on Asana's work management platform. You use them through natural language commands, directly in your development environment. The listing says those commands can create tasks, track project status, manage assignments, search across workspaces and update goals. A request such as "Find all my incomplete tasks due this week" is the kind of command it means.